You can open a Claude Code prompt with a path like `/var/log/syslog`, or paste Lean code whose doc comment begins with `/--`, and Claude receives it as a regular message. Claude Code looks at the first word following the slash: when that word is a path or begins with punctuation, the prompt isn't handled as a command. These two cases are exceptions to reading a `/` prefix as a command name.